**Code review: a custom tool handler for Claude Managed Agents async tools (Python SDK)**

The session under review was created with `async_tools={"type": "enabled"}`, so the agent keeps working while calls run. This handler is called from inside the stream-reading loop, and `run_custom_tool` is the team's own slow function:

```python
def handle(event):
    if event.type == "agent.custom_tool_use":
        text = run_custom_tool(event)
        client.beta.sessions.events.send(session.id, events=[{
            "type": "user.custom_tool_result",
            "custom_tool_use_id": event.id,
            "content": [{"type": "text", "text": text}],
            "is_error": False,
        }])
```

**Permission is ignored.** The tool runs for every event. It should start immediately only when `evaluated_permission` is `allow`, and a call marked `deny` must not run at all.

**The `ask` path is missing.** For `ask`, the client has to allow or deny the call when the event arrives. An allowed custom tool starts later, once the server has echoed the confirmation. The handler needs somewhere to keep such calls until the echo comes.

**The loop is blocked.** While `run_custom_tool` works, nothing reads the stream. Run it in the background. After that change calls can overlap, so put a guard around whatever the tools share.

**Nothing prevents a second run.** A single call can be listed by several idle events, even after it has started, so any code that also acts on idle events could run it again. Save the call's event ID before starting the tool, and save the result before sending it. An in-memory set is lost on restart, so use storage that outlives the client.